**Q: Does every latency technique for Claude apply everywhere, or does it matter that our service runs on the Agent SDK?**

It matters in two ways. On a framework such as the Agent SDK or Managed Agents, the framework sets many of the latency levers, meaning the settings and design choices that affect how long a task takes. Only some stay under the control of your application's code, so begin by working out which ones those are.

The platform you run on is the second constraint, because the set of available levers differs from one platform to another. A technique that helped a team on a different platform, or one calling the Claude API directly, may not be available for you to change.